**Results of the IRC's Claude dashboard pilot in Burkina Faso**

The International Rescue Committee (IRC), which delivers health care and humanitarian aid, ran a pilot in Burkina Faso that used Claude to turn inconsistent frontline health data into offline HTML dashboards. Kristy Crabtree, the IRC's Global Lead of Technology for Programs, described the results in a conversation with Anthropic.

Her main example concerned sexually transmitted infections (STIs). A dashboard surfaced a spike, and the health team, having seen the visualization quickly, spoke with frontline workers about what they were doing. Those workers had already changed how they communicate with youth in health facilities about STI prevention and response. The spike was therefore no cause for alarm. It confirmed that the modified outreach was working: more young people were coming in to seek services.

Because staff were already taking action based on the visualizations, Crabtree said, the Burkina Faso team wanted to continue using them and "might protest if we refused." Interest had also moved beyond health. The IRC's nutrition and economic recovery teams wanted to do the same thing, just from word of mouth. In her words, "This is trying to scale on its own."

Crabtree drew a point about language from the STI case. She said the visualizations made for better health outcomes in Burkina Faso, and that the IRC knew its STI prevention and response had worked because it had better visualizations. She wanted the humanitarian sector to describe such cases as "health outcomes changed in this way, and AI was a part of that," instead of "AI did this thing."